Priya is a platform engineer at a logistics firm that reaches Claude through Amazon Bedrock. She wants to know whether her developers can use Claude Code's monitoring features on that setup, and whether the answer differs for a second team that keeps telemetry turned off.

Claude Code 2.1.310 settled both questions. According to the Claude Code changelog, that release added the Monitor tool and plugin monitors on Bedrock, Vertex, and Foundry. It also added them when telemetry or nonessential traffic is disabled, so the second team is covered as well.

One restriction arrived in the same change: long foreground sleeps are now blocked in those settings too. If Priya's developers on Bedrock see a long foreground sleep blocked after updating to 2.1.310, this change is the reason.